**Q: While setting up Claude for my org, I keep hearing about "connectors" and "enterprise search." What should an admin read?**

Connectors are used to extend Claude, and the Help Center article on them is titled "Use connectors to extend Claude." Enterprise search has its own Help Center article, "Use enterprise search." Claude Academy includes both among its admin references for setting up Claude in an organization, in the Reference list of the "Set up and govern Claude" page. They appear there together with articles on other admin topics, such as roles and permissions, audit logs, and project visibility and sharing.